Error messages returned by the Claude API's OpenAI SDK compatibility layer are meant for logging and debugging only. The layer, which accepts requests to Claude from an official OpenAI SDK, keeps its error format consistent with the OpenAI API. The detailed wording inside an error is a separate matter and is not equivalent to what OpenAI sends. A 400 error for setting `n` to a value other than 1, for example, arrives in the familiar format, but its text should not drive program logic.